Exploring AI use cases without worrying about the safety of its data was something the team at Sigma was free to do, by its data leader's account, because world-class AI models were accessible within Sigma's trusted Snowflake environment. That access was described as "instrumental." The remark comes from Jake Hannan, Sigma's Head of Data, in Anthropic's customer case study on Snowflake and Claude.